A newsroom's writing assistant starts Claude's reply for it in four places: to force a format, to skip chatty openers, to resume cut-off drafts and to restate the house style. Each is an assistant prefill, a final assistant turn in `messages` that the model continues. Claude Haiku 5.5 rejects prefills with a 400 error, so the team's Messages API requests must end with a user turn, and each use gets its own substitute.

- **Format:** use structured outputs. For classification, such as tagging a story's desk, use tools with enum fields.
- **Chatty openers (preambles):** ask for a direct answer in the system prompt.
- **Cut-off drafts (continuations):** move the continuation into the user message, for example "Your previous response was interrupted and ended with `[previous_response]`. Continue from where you left off."
- **House style (context reminders):** put the reminder in the user turn.